**A status line program in the wrong location**

Claude Desktop on third-party (3P) runs a status line program, which prints the line of organization text above the message box, only from a location that users can't change. A program in a user-writable folder, or on Windows at a path outside `Program Files`, are examples of setups it declines to start. The evidence is in `main.log` in the device's logs directory, where a `sessionStatusLine` entry reads `was not run` and names the reason to correct.